To see daily activity for a few RBAC groups and not the whole Claude Enterprise organization, name each group in its own query parameter; members of any listed group are matched, and up to 100 entries fit in one request:

```
GET /v1/organizations/analytics/summaries?starting_date=2026-01-15&filter[]=rbac_group_id:{id1}&filter[]=rbac_group_id:{id2}
```

A bare group UUID works as the id, and so does the tagged `rbac_group_...` id that responses and the spend-limits API emit. No other dimension can be filtered on. This is the `filter[]` parameter of Get Activity Summaries in the Claude API, which requires the `read:analytics` scope.